**Which streaming event has the generated text, and how do I tell when a block is finished? Claude Messages API, raw HTTP.**

Generated text arrives in `content_block_delta` events, and `content_block_stop` marks the end of the block. When you send `"stream": true`, these Server-Sent Events look like this:

```
event: content_block_delta
data: {"type":"content_block_delta","index":0,"delta":{"type":"text_delta","text":"Hello"}}

event: content_block_stop
data: {"type":"content_block_stop","index":0}
```

Inside the delta event, the `delta` object has the type `text_delta`, and its `text` field holds the words, `Hello` in this case. Both events include an `index` identifying the content block. A stop event with `index` 0 closes block 0, the same block the delta belongs to.